How long do Safety Case files and team responses last in your own Amazon S3 bucket under Enterprise Frontier Safeguards, a beta feature? By default they expire after about 7 years (2,555 days), and you can choose another period of up to 9,999 days. A summary doesn't always get the full period, because it expires at 28 days if that date arrives first. You pick the number through `ReviewExpiryDays` in the CloudFormation template or `review_expiry_days` in the Terraform file. No other value in the setup file is yours to set.